**The analytics total is going into a budget review as "what our support bot costs on the Claude API." Anything wrong with that?**

Possibly, because reports from the Usage and Cost Analytics API describe the whole organization, not one application. Run two checks before attaching your bot's name to the figure. First, compare the models in the report with the models your request-building code calls; they should be the same. Second, estimate the bot's token volume from its code and see whether the reported volume is a believable order of magnitude. If either check fails, other traffic is mixed in, such as another team's project or Claude Code and Console use. Reconcile the report against your code estimate and narrow the reads with filters before quoting anything.